**Handling an unfamiliar Purview label answer**

Code that reads Microsoft Purview sensitivity label results from the Claude Compliance API needs a fallback case for values it has no handling for. The correct fallback is "not known": an unfamiliar value says neither that the file had a label nor that it lacked one. The value in question is the `type` of `purview_sensitivity_labels`, a field returned by Get file metadata at `GET /v1/compliance/apps/chats/files/{claude_file_id}`.